Before moving her thesis code's cleanup jobs off her own computer, Hana, a graduate student on a Claude Pro plan, asks a budget question. If Claude works on a remote machine for her, will a server bill show up at the end of the month?

With Claude Code cloud sessions, there is no separate charge for the cloud VM, the virtual machine the session runs on. A cloud session is a Claude Code session running on cloud infrastructure, and it is available on her Pro plan.

The work is still metered. Cloud sessions count toward her plan's usage limits alongside the rest of her Claude and Claude Code usage. When Hana plans a heavy week, she should count her chats with Claude, her terminal sessions in Claude Code, and her cloud sessions together against those limits.